# Knockout check versus similar marks check

The ip-legal plugin in Anthropic's claude-for-legal repository has a `/clearance` skill that screens a proposed trademark in two distinct stages. Both produce material for attorney review, and neither declares a mark clear.

| | Knockout check | Similar marks check |
|---|---|---|
| **Timing** | Before any database search | After the knockout check |
| **Looks at** | The proposed mark itself | Prior marks |
| **Question** | Does an intrinsic problem kill the mark regardless of prior registrations? | Which earlier marks are potentially confusingly similar? |
| **Needs a database?** | No | Uses whatever search connectors are available |

The knockout check works through a fixed list of eight bars. A mark may be generic, descriptive, deceptive or deceptively misdescriptive, primarily geographically descriptive or deceptive, or primarily merely a surname. It may suggest a false connection or contain prohibited matter. A design mark or trade dress may also be functional. Claude has to give every category a written entry, either "no issue identified" or a specific flag backed by a one-line reason. The skill rules out a blank table of passes, and it forbids explaining away an issue that is clearly there.

The similar marks check has a narrower mandate than its name might suggest. Its purpose, in the skill's words, is to "find potentially confusingly similar prior marks," and deciding whether confusion is likely falls outside it. That judgment belongs to the attorney. The practical difference is that the knockout stage asks Claude for a plain assessment of each bar, while the similar marks stage asks it to surface candidates and hand the conclusion to counsel.